**Free ways to inspect a finished run?**

*I'd like to understand how my Claude Managed Agents dynamic workflow run organised its work, but I don't want to spend anything on another agent turn yet. What can I look at?*

Three things cost no paid turn in Managed Agents (beta):

1. The run's phases, from its `workflow_run.created` event.
2. Each thread's first input, an `agent.thread_message_received` event on that thread's own stream.
3. The `system` on the thread's `agent`, for each agent that the workflow defined.

Read together, they show how the work was split and what each thread was first told. That makes them the first step when you review a run's quality, cost or speed. The workflow text is a separate matter: only the agent can print it, and asking it to is a paid turn.